An attorney who runs a two-person office advises app makers on their releases. Nobody sits above her, so a setup questionnaire that asks who approves her decisions would have no sensible answer.

The `cold-start-interview` skill in Anthropic's product-legal plugin (anthropics/claude-for-legal on GitHub) handles this once she chooses "Solo / small firm (no hierarchy)." It tells Claude to skip escalation-chain questions in Part 1 and elsewhere. In place of "who approves above your threshold," Claude is to ask "when do you call in outside counsel or a colleague for a second opinion." In her practice profile, the plugin's saved configuration, the escalation matrix maps to *consult* rather than *route for approval*. The question about what the GC (general counsel) asks in every review becomes "what do you always double-check before shipping."